**`ANTHROPIC_BEDROCK_REGION`: effect, signing and overrides**

In the latest version of the `ant` CLI, `ANTHROPIC_BEDROCK_REGION` names an AWS region and directs the request to Amazon Bedrock's `bedrock-runtime` endpoint. The `--bedrock-region` flag does the same job. The CLI signs with credentials from the default AWS credential chain, except when `AWS_BEARER_TOKEN_BEDROCK` is set.

The region setting ranks below several others that can send the request elsewhere. Leave these unset:

* `ANTHROPIC_API_KEY` and `ANTHROPIC_AUTH_TOKEN`
* an `ant` profile chosen through `--profile` or `ANTHROPIC_PROFILE`
* Workload Identity Federation variables
* settings for any other cloud platform